Keeping MCP server configuration and authentication together is the Claude Agent SDK's approach. Claude Managed Agents (beta) separates the two concerns. Which servers the agent uses is declared on the agent, while the credentials for those servers are provided on the session, through a vault. The SDK setting that you unpack into these two pieces during a migration is `mcp_servers` in Python, or `mcpServers` in TypeScript.